**A reviewer rejected my `$block->type === 'thinking'` check on a Claude response and called it a bug. Was it wrong?**

It wasn't a bug. In the Anthropic PHP SDK, that string comparison correctly identifies a thinking block, the content block that carries Claude's extended thinking. A class check against `ThinkingBlock` identifies the same blocks:

```php
use Anthropic\Messages\ThinkingBlock;

foreach ($message->content as $block) {
    if ($block instanceof ThinkingBlock) { // or: $block->type === 'thinking'
        echo $block->thinking;
    }
}
```

Your reviewer may have had static analysis in mind. `instanceof` does one extra thing: it narrows the type for PHPStan, so the analyzer treats `$block` as a `ThinkingBlock` inside the branch. In a codebase checked by PHPStan, that is a reason to prefer the class check.